Dxdocs is one of the components included in the DevExpress Office & PDF File API plugin, which is listed in the Claude marketplace. According to the plugin's listing, Dxdocs connects to api.devexpress.com. It appears under "What's included" together with the plugin's skills, such as `devexpress-office-file-api-barcode` and `devexpress-office-file-api-pdf`, which support headless .NET document automation.